Olu is writing Python code for a warehouse dashboard that routes requests from Claude on Amazon Bedrock to his own functions. He was planning to parse Claude's sentences to guess which function it wants.

No guessing is needed, because the `toolUse` part of Claude's assistant message carries three fields:

- `toolUseId` is a unique identifier, needed when sending back the tool result.
- `name` is the exact tool name from Olu's JSON schema that Claude wants to call.
- `input` is a dictionary of arguments Claude wants passed to the function, such as `date_format` set to `"%H:%M:%S"` for a `get_current_datetime` tool.

```python
response = client.converse(**params)
for part in response["output"]["message"]["content"]:
    if "toolUse" in part:
        tool_use_id = part["toolUse"]["toolUseId"]
        name = part["toolUse"]["name"]
        args = part["toolUse"]["input"]
```

Olu looks up his function by `name` and calls it with `args`.